**How do I see the actual prompt text in telemetry?**

*Debugging an agent built on the Claude Agent SDK. My OpenTelemetry events show that a prompt happened but not what it said. Is there a switch?*

Set the environment variable `OTEL_LOG_USER_PROMPTS=1`. Prompt text is content, which the Claude Agent SDK does not record by default. With the variable set, the text shows up in two places: on `claude_code.user_prompt` log events, and on the `claude_code.interaction` span, which wraps a single turn of the agent loop when tracing (beta) is enabled. You can set it in the process environment or per call in the `env` option. Keep it unset unless your observability pipeline is approved to store the data your agent handles.